**Long-prompt rates for Claude Haiku 5.5 on a Claude apps gateway**

Claude Haiku 5.5 has a list price with two levels: a normal rate and a higher rate for prompts over a token threshold. The Claude apps gateway's usage meter, which estimates the cost of each request for spend limits, applies the higher rate when the gateway server runs Claude Code v2.1.293 or later. Once a prompt exceeds the threshold, the whole request is priced at that rate. Three token types count toward the threshold: input tokens, cache reads, and cache writes. A matching `pricing.overrides` row can replace this pricing.